The Excel model that Claude built in Claude Academy's financial modeling example had functional formulas throughout and followed private equity (PE) standard color coding. Blue marked inputs, black marked calculations, and green marked cross-sheet references. On the Financial Model sheet, the assumption cells used blue text, and calculations ran automatically through the P&L and cash flows.